"Invest at your own risk" is Anthropic's advice on offers to take part in an investment in the company. It tells anyone who is offered a way to participate in an Anthropic investment to assume that the offer is invalid. This holds even when participation would be on an indirect basis. The advice follows from Anthropic's transfer restrictions, which make any sale or transfer of its stock void without approval from its Board of Directors.